An assistant principal receives a leveled social studies lesson and wants a checklist of what must be present beyond the tiered tasks, and where to look for each item. Rule R5, required pedagogical infrastructure, in the social studies reference of Anthropic's `k12-lesson-differentiation` skill requires every differentiated lesson to include all four of these elements. A formative check, a prompt that gauges readiness, appears in the teacher plan and the per-level worksheet. An anchor activity, a standard-aligned task for early finishers, appears in the teacher plan and all three worksheets. Flexible-grouping language, which keeps tier assignments revisable, goes in the teacher plan. Per-level misconception notes also go in the teacher plan. She can therefore check the plan for all four and the worksheets for the first two.